**Q: My understanding is that removing an add-in manifest with the claude-for-msft-365-install plugin on a Mac leaves a user's chat history alone, because they're stored in different places. True?**

Yes, that is the plugin's claim. Its `verify` skill calls it the load-bearing claim of the plugin: clearing a manifest never touches the user's chat history.

On macOS, each Office app has a container at `~/Library/Containers/com.microsoft.<app>`. Inside it, manifests live in `Data/Documents/wef`, while storage lives in `Data/Library/WebKit/WebsiteData`, a separate subtree. The skill does not leave the claim as an assumption. It says to verify it by snapshotting both trees around the operation and diffing them, and the diff should show only the removed manifest.